Anthropic's Customer Support plugin includes MCP connections, its links to outside tools, in six categories. Chat uses Slack, for internal discussions and customer channel context. The support platform is Intercom, for ticket history and customer conversations. The CRM is HubSpot, for account details and contact information. Guru and Notion serve as the knowledge base, for internal documentation and runbooks. Atlassian is the project tracker, for bug reports and feature requests. Email and cloud storage come through Microsoft 365, for customer correspondence.